A second model ID elsewhere in a request can cause a 400 error even after the main model is correctly set to `claude-opus-5-6`. Naming a Haiku model, a Sonnet model or an Opus model older than Claude Opus 5 as an advisor gets rejected, and listing a fallback that isn't permitted for Claude Opus 5.6 can fail too. Two beta features hold such names: the advisor tool and the `fallbacks` list, written `Fallbacks` in C# and Go.